Anthropic's single-agent-loop-kit scores every change on the same eval before and after, and part of the support-desk example's eval is reserved for catching breakage. Tasks t13 through t19 are there to reveal when a change has broken something, and they are marked `break-check`. Coverage of each domain comes from the earlier tasks, numbered t01 through t12. Both ranges belong to the example's `evals/golden.jsonl` file.